Dmitri handles IT for a logistics firm whose dispatchers rely on a niche fleet-scheduling app. They export its data by hand and paste it into a channel whenever they want Claude's help. Dmitri checks which services have setup guides, finds no entry for the app, and nearly gives up.

A missing guide doesn't rule a service out in Claude Tag. An admin can add any app that has an API, either as a custom connector or as a custom MCP server, and that includes services with no connection guide. Because the scheduling app has an API, it qualifies. Dmitri opens Connect a custom service, which describes the credential types and form fields.

He should create a dedicated account for Claude in the app instead of using his own login, because everyone in a channel where the connector applies can use it through Claude.